For the Zoom client to load a Zoom App and what it depends on, several domains must be permitted. Each API domain called directly from the frontend is one, and so is each CDN domain supplying fonts, CSS or images. An app using the CDN also adds `appssdk.zoom.us`, and every app adds its own domain (`yourdomain.com`, for example). The Zoom Apps architecture guide in the Zoom plugin (anthropics/knowledge-work-plugins) says all of these belong in the app's domain allowlist.